To make a Claude Code plugin's script apply a different level of validation depending on its settings, a bash `case "$MODE" in` statement can dispatch on the `mode` field read from the `.local.md` file. The sample branches are `strict`, `standard` and `lenient`. Just before branching, the active values are reported on stderr with `echo "Configuration loaded: mode=$MODE, max_size=$MAX_SIZE" >&2`. Both steps finish the complete example in the parsing-techniques reference of the plugin-settings skill, part of Anthropic's plugin-dev toolkit.